**Q: I put settings in the repo root's `.claude/settings.json`. They cascade down when I run Claude Code from a package folder, like CLAUDE.md does, right?**

They don't. CLAUDE.md files load from your working directory and its parent directories at launch, but project settings in `.claude/settings.json` aren't inherited from parent directories that way.

The directory where you launch `claude` determines three things:

1. Which files Claude can read and edit without an additional permission grant.
2. Which CLAUDE.md files load into context at startup.
3. Which project settings apply.

So in a monorepo, decide first whether you'll start from the repository root or from a subdirectory such as `packages/api/`. That choice determines where your settings files need to live.